A technical writer wants to know whether a set of migration instructions holds up when the reader is not a programmer and cannot ask the author for help.

Run 2 of the Claude Code Migration Kit tested that condition. It took place on 2026-06-11 in Claude Code on a developer workstation, and it ported tinyexpr from C to Rust. The run notes describe tinyexpr as a ~730-line C expression parser under the zlib license with a function-pointer-heavy core. The run was a cold start: a non-engineer drove it, following only the kit's docs. The kit's author was firewalled, so every gap in the docs became a logged finding instead of a question. The run is marked COMPLETE, and the notes list 13 findings about the kit, all since fixed.